`stop_reason`, a field on the Claude API response, steers the Python conversation loop in the Claude Cookbook recipe "Tool search with embeddings" (November 24, 2025). The value `end_turn` means the conversation is complete, so the loop prints Claude's final text and exits. The value `tool_use` makes the loop run the requested tools and continue. Every other value is reported as "Unexpected stop reason", and the loop breaks.

```python
if response.stop_reason == "end_turn":
    ...  # print the final text blocks
    break
if response.stop_reason == "tool_use":
    ...  # run tools, append tool results
else:
    print(f"\nUnexpected stop reason: {response.stop_reason}")
    break
```